**`org_parent_search_performed`**

`org_parent_search_performed` is the Claude Compliance API activity type recording that an organization parent search was performed. It is a minimal record: its only fields are `type`, `actor`, `id`, `created_at`, `organization_id` and `organization_uuid`. Of these, `actor` is the required one, and the two organization fields may be null. Activities of this type can be requested on their own with the `activity_types[]` query parameter:

```
GET /v1/compliance/activities?activity_types[]=org_parent_search_performed
```